Claude Models on Google Cloud (Google managed) carries a specific warning for platforms that link a Google Cloud project in Anthropic's Verification Portal to make user profile IDs work. Once the platform's company accepts zero data retention (ZDR) terms, the link can give ZDR to every end customer in that project. The platform can't take the link back on its own, because unlinking a project isn't available to it.